**How a Windows user gets sandboxed shell commands in Claude Code**

A developer on Windows who wants limits on the folders and hosts that Claude's shell commands can reach has two things to arrange. First, Claude Code has to be running inside WSL2. Second, the programs bubblewrap and socat have to be installed, exactly as on Linux, followed by a restart of Claude Code. Those are the Windows prerequisites for Bash sandboxing.